The finalizer `argocd.argoproj.io/hook-finalizer` matters at the end of removing a Claude Enterprise MCP tunnel from a cluster where Argo CD manages the install. In the step that deletes the stored credentials, a Kubernetes object may stay after you delete it. The fix is to take this finalizer off that object, and `kubectl edit` is one way to do so.